# How to rename a memory on Amazon Bedrock

A memory is a text document kept at a path inside a memory store, part of the Managed Agents beta API. On Amazon Bedrock, a rename goes through the Update a Memory endpoint, `POST /anthropic/v1/memory_stores/{memory_store_id}/memories/{memory_id}`, on the host `https://bedrock.$AWS_REGION.amazonaws.com`. That one endpoint can change a memory's content, its path, or both.

1. Collect the two IDs for the URL. `memory_store_id` identifies the store that holds the memory and looks like `memstore_...`. `memory_id` identifies the memory itself and looks like `mem_...`.
2. Put the new location in the optional `path` body parameter, which takes a string or null. A request without `path` keeps the current path.
3. Sign the request with AWS SigV4. In curl, `--aws-sigv4` names the region and the `bedrock` service, `--user` carries the access key ID and secret access key, and the `x-amz-security-token` header carries the session token.
4. Add the `Content-Type`, `anthropic-version` and `anthropic-beta` headers shown here.

```bash
curl https://bedrock.$AWS_REGION.amazonaws.com/anthropic/v1/memory_stores/$MEMORY_STORE_ID/memories/$MEMORY_ID \
    -H 'Content-Type: application/json' \
    -H 'anthropic-version: 2026-10-21' \
    -H 'anthropic-beta: managed-agents-2026-04-01' \
    --aws-sigv4 "aws:amz:$AWS_REGION:bedrock" \
    --user "$AWS_ACCESS_KEY_ID:$AWS_SECRET_ACCESS_KEY" \
    -H "x-amz-security-token: $AWS_SESSION_TOKEN" \
    -d '{"path": "/archive/release-checklist.md"}'
```

After this call, the memory lives at `/archive/release-checklist.md` and has the same `id` as before. Memories are retrieved, updated and deleted by ID, and the ID stays the same when the path changes, so any script that stored the `mem_...` value can continue to use it.